**Code that quietly alters Claude's replies**

Between receiving a Claude API response and sending the next request, application code often handles the reply: a stream parser assembles it, a filter removes what looks blank, a serializer stores it. Any of these can damage an assistant turn on a model with preserved thinking, such as Claude Fable 5.2. What must go back is the full `content` array, every block in sequence. A thinking block that shows no text belongs in it too, since the encrypted reasoning sits in its `signature`. Turns containing a `fallback` block are governed by their own rule instead.